# Design note: where a team puts `attributionProject` in Claude Code

**Purpose.** The `attributionProject` setting causes an organization's usage reports to list a person's Claude Code usage under a claude.ai Project. It works from Claude Code v2.1.305, and Project-level reporting is open to organizations on a Claude Enterprise plan that are eligible for Project tags.

**Value.** The key holds a string: a Project UUID, a Project ID, or a billing group on a Claude apps gateway. For a Project, the address decides the form. An address such as `https://claude.ai/project/<uuid>` yields the UUID. An address with a `chan_` ID after `/project/` yields that ID, cut off at any question mark, and this form requires v2.1.318 or later.

**Placement options.** All four kinds of settings file accept the key.

- `~/.claude/settings.json` (user) makes a Project the default for one person's sessions.
- `.claude/settings.json` (project) and `.claude/settings.local.json` (local) are a repository's own files.
- Managed settings are deployed by the organization.

**Constraint on repository files.** A value in the repository counts only after the repository's folder is trusted, or a folder above it whose trust covers it. Scripts need attention here: `claude -p` and SDK runs read the key from the repository's files only where that trust already exists.

```json
{
  "attributionProject": "4b1d7e2a-9c3f-4e8a-b6d1-2f5a7c9e0b13"
}
```

**Leaving it out.** The key is unset by default. Usage then goes under a Project only when something else names one, for example the organization's default from `attributionProjectPolicy`.